**`prompt-audit`: pattern tables, report and diff**

`prompt-audit`, a `/claude-api` subcommand, examines the prompt surface of a Claude API project, meaning its prompts, skills and tool descriptions. In a cost optimization pass it handles the wording of the prompt as one lever on input tokens. Its pattern tables serve as the reference for recognizing dated prompt text. Running it produces two things, a report and a proposed diff, and both fold into the deliverables of the `cost-optimize` workflow. A project whose prompt surface is small and was recently audited can leave it out.